**I remember that Claude API batch processing is 50% off and cache writes cost 1.25x, or 2x for the 1-hour duration. Safe to build my savings estimate on those?**

Check them first. Those figures match what Anthropic's cost guidance quoted when it was written, but pricing multipliers such as cache write rates and the batch discount can change. Before you compute a savings ceiling (the most that a given change could cut from your bill), open Anthropic's current Pricing page and confirm each multiplier there. If the page disagrees with your memory, use the page. Look up the cache-read rate on the same visit, because it differs by model. Even with verified rates, a ceiling is a planning number; measured runs on your own workload supply the real result.